**I want to use my own encryption key with Claude, and our org is managed through AWS. Which setup do I follow?**

Check the Claude Console sidebar. If it shows **Account managed by AWS**, use the customer-managed encryption keys (CMEK) setup for Claude Platform on AWS. In that procedure you create an AWS KMS key in your own AWS account and then attach the key to a workspace. If the sidebar doesn't show that label, this setup isn't yours, and you follow the separate "Set up CMEK with AWS KMS" procedure instead. Both procedures involve AWS KMS, so the sidebar label is what tells them apart.